Daniel leads a platform team whose engineers have begun installing their own Claude Code add-ons. He wants to enforce a house rule inside Claude Code itself, and so far he has only a wiki page asking people to follow it.

An administrator can enforce a policy with a mod, which is a plugin of JavaScript or TypeScript handlers that can watch an event, change it, or take it over. The model to study is the built-in `sec-default` mod, the guard that protects what an organization manages from the mods a user installs. Its code is public in the anthropics/claude-code repository as a complete plugin with its hooks module and tests:

```
https://github.com/anthropics/claude-code/tree/main/mods/sec-default
```

Among the built-in mods, its name is `cc-plugin-sec-default`. Users can't turn it off, and an administrator sets the order in managed settings.